MCP (Model Context Protocol) setups have two items in a Messages API migration to Claude Opus 5.6. If you use the MCP connector, pin your MCP tool lists, a capability that is in beta. If the API rejects an MCP server, rename that server. The two items cover code coming from Claude Opus 5.5, 5, 4.8, 4.7, 4.6, 4.5, and 4.1, as well as Claude Sonnet 5.5 and Claude Sonnet 5.